Every click in a ski-resort conditions checker is followed by a fresh picture of the page and a full dump of its text, because the developer thought more context couldn't hurt. The monthly bill suggests otherwise.

His agent uses Claude's browser use tool (`browser_toolset_20260801`), which follows standard tool use pricing. The toolset definition, about 6,600 input tokens with default members, is only one part of the cost. The executor, meaning his own code that carries out Claude's browser calls, adds the rest through what it returns. Screenshots and `zoom` images placed in tool results are billed as image input. Text results consume tokens too, whether they hold an accessibility tree, page text, or console or network entries. Both of his habits therefore show up on the bill. The `usage` field in each Messages API response gives the exact token count for that request.